**Q: Reg Monitor: which worker writes files, and where does the output land?**

The `digest-writer` worker. In Reg Monitor, the Claude Managed Agent template for regulatory feeds in Anthropic's claude-for-legal repository, `digest-writer` is the holder of write access among the three isolation tiers. Its tools are `Read`, `Write` and `Edit`. It has no connectors, and it does not touch untrusted documents such as raw feed content, which only the `feed-reader` worker handles. It produces the digest as a dated Markdown file:

```
./out/reg-digest-<YYYY-MM-DD>.md
```

It also emits a `handoff_request`, which asks for the digest to be delivered through Slack.